The credential precedence chain in the Anthropic SDK decides which credential a Claude API client uses. It has five tiers, checked in this order: constructor arguments, then `ANTHROPIC_API_KEY` / `ANTHROPIC_AUTH_TOKEN`, then an explicitly set `ANTHROPIC_PROFILE`, then the environment variables for Workload Identity Federation (authentication with short-lived tokens from your own identity provider), and last the implicit active profile. Resolution stops at the first source that yields a credential.